**Quick check: Rogo is just a research tool, right? It doesn't produce actual deliverables?**

That's only part of what it does. According to its Claude Marketplace listing, Rogo, a finance research platform powered by Claude, conducts company and market research, and it also generates institutional-grade decks and financial models. The output therefore includes finished work products as well as analysis. On the deck side, the listing names items such as pitch books and investment committee memos, and on the modeling side it names DCFs, LBOs and forecasts, among others.